**`ANTHROPIC_FEDERATION_RULE_ID` and the other ID variables**

`ANTHROPIC_FEDERATION_RULE_ID`, `ANTHROPIC_ORGANIZATION_ID`, `ANTHROPIC_SERVICE_ACCOUNT_ID` and `ANTHROPIC_WORKSPACE_ID` carry the IDs for Claude API Workload Identity Federation. An EKS Pod spec sets them as container `env` entries:

```yaml
env:
  - name: ANTHROPIC_FEDERATION_RULE_ID
    value: fdrl_...
  - name: ANTHROPIC_ORGANIZATION_ID
    value: 00000000-0000-0000-0000-000000000000
  - name: ANTHROPIC_SERVICE_ACCOUNT_ID
    value: svac_...
  - name: ANTHROPIC_WORKSPACE_ID
    value: wrkspc_...
```

The organization ID is a UUID. The workspace entry is required when the federation rule covers multiple workspaces.